**Minutes: weekly change board, Claude Tag requests**

Our Claude Enterprise organization manages Claude Tag through the Claude Tag API (beta) and keeps read-only mode on. The mode refuses certain changes that people make by hand in claude.ai and Slack. The board reviewed five requests.

**1. Move `#data-eng` to a self-hosted runner pool.** Approved as a manual change. Read-only mode refuses hand edits to the environment setting (`environment_id`), with one exception: starting or stopping the use of a self-hosted runner pool. The requester was told that any other environment switch will be refused.

**2. Connect the design agency's Slack workspace.** Approved and assigned to Priya. A new connection to a workspace or Enterprise Grid is allowed when an organization owner makes it, and she is one.

**3. Add the Sales workspace from our connected Grid.** No manual step. Adding a workspace of an already connected Grid by hand is refused. The workspace is set up automatically the first time someone uses Claude in it, which is allowed.

**4. Delete the retired "Q2 reporting" Bundle.** Blocked. This Bundle is neither the on-call Bundle nor a channel's own Bundle, and it is still attached to a workspace. Deleting it while attached to a channel, group direct message, or workspace is refused, and detaching it there by hand is refused too. Its attachment on the Slack defaults (Claude Tag's **Slack** page in claude.ai) can be removed by hand.

**5. Attach the "Finance tools" Bundle to a group direct message.** Deferred. The manual change is refused, and the API can't make it whether the mode is on or off. An organization owner must turn read-only mode off first.

Marco asked whether Priya could push items 4 and 5 through as an owner with the mode left on. She can't: a refused change is refused for organization owners as well.